Messages page cursors in the Compliance API, the `page` values used with `GET /v1/compliance/apps/sessions/local/{session_id}/messages`, expire 24 hours after the first page of the walk. A walk is the sequence of requests that pages through one local session's transcript. When a later run returns to a session, for instance after a 503 interrupted it, send the request without `page` and read that session from the start instead of reusing a saved cursor.